A prompt audit checks a system prompt against the Claude model now running it and removes patterns left over from an older model. In Anthropic's support-desk evaluation of 44 tickets, auditing prompts written for Claude Opus 4.8 made them 14% cheaper per ticket on Claude Opus 5 than they were before the audit. The share of tickets Claude Opus 5 resolved correctly rose from 92% to 97%. The 95% confidence interval on that accuracy gain is 3 to 8 points.